Amara, a front-end developer, installs a plugin for Claude Code inside VS Code and wants to fill in its settings there too. She is also tidying up and worries about switching off something that her whole team relies on.

The Manage plugins dialog in the Claude Code extension for VS Code handles both concerns. Version 2.1.285, dated September 29, 2026, added a plugin options form to it. Installing a plugin that has options asks for the ones that are unset, and a gear on the plugin's row changes them later.

The same release changed the dialog to ask for confirmation before removing a marketplace or turning off a plugin that the project's shared `.claude/settings.json` turns on. Amara answers the form during installation, clicks the gear when a value changes, and gets asked first if her cleanup reaches a plugin that the shared file enables.